A table returns 1,000 rows on its own and 3,500 once it is joined to a second table:

```sql
SELECT COUNT(*) FROM table_a;  -- 1,000
SELECT COUNT(*) FROM table_a a JOIN table_b b ON a.id = b.a_id;  -- 3,500 (uh oh)
```

A rise like this is the cue to find out whether the relationship between the tables is 1:1 or 1:many, because a many-to-many join can multiply rows without warning and inflate both counts and sums. The `/validate-data` skill in Anthropic's knowledge-work-plugins data plugin uses this example and calls the pitfall join explosion.